`claude.com/blog/best-practices-for-prompt-engineering` is the address of Anthropic's blog post on best practices for prompt engineering. The post deals with general prompt engineering craft beyond the techniques that are specific to Claude. Despite the similar title, it is a different resource from the "Prompting best practices" page, which is the living reference for Claude prompting techniques and holds model-specific tuning guidance for Claude's latest models.